A school secretary is clearing out old digital newsletters and hesitates over one from three years ago. If the principal asks for it next month, will it be gone for good?

Deleting a collection through the Flipsnack connector for Claude moves it to the Flipsnack trash, and from the trash it can be restored. A collection here is a flipbook item in the school's Flipsnack account, such as that newsletter. If the principal does ask, the trash is the place to recover it from.

There is also a check before anything moves. Deletion is marked as destructive in the connector, so Claude asks before running it. The secretary names the newsletter, Claude asks whether to go ahead, and she confirms. The connector's tools include `collection_delete`.